The text watermark is Anthropic's mark on text produced by Claude, and it is present in text that supported Claude models generate. Coverage is limited to certain models and platforms. Anthropic names them in the support article "How Claude marks AI-generated content" at https://support.claude.com/en/articles/16266773-how-claude-marks-ai-generated-content. A separate post, "How Claude's text watermark works" at https://www.anthropic.com/news/claude-text-watermark, gives the background.